Picture an app running on Claude Sonnet 5.5 and a prompting tip from Anthropic that is tied by name to Claude Opus 5. The tip counts as measured on Opus 5, so the app's own evaluations should check it before it is adopted for Sonnet 5.5. Had the tip named no model, it would be one of the general techniques meant for current Claude models as a whole.